Fatima administers the server that runs a nightly review agent. The job's environment file and saved session file sit in a folder on that same machine. One check already keeps the agent out, but she wants another barrier that does not depend on the first.

The Claude Cookbook's scheduled repository reviewer, built on the Claude Agent SDK for Python, adds a `disallowed_tools` rule to its `ClaudeAgentOptions` object:

```python
if service_dir is not None:
    options.disallowed_tools = [f"Read(/{service_dir}/**)"]
```

The rule blocks the Read tool on the service directory, where the env and session files live. It is a second, independent layer beside the reviewer's `PreToolUse` hook, a callback that denies reads outside the repository and so already denies these reads. The rule is set only when `service_dir` is passed. The deployed companion script adds it, while the notebook's calls leave it unset. Reads also follow the job user's own file access.